A developer at a grocery delivery company wants a Slack channel to stop using its own Claude model and follow the workspace again. She removed `model` from her update payload, and the old value stayed.

In a `settings` object of the Claude Tag API (beta, Claude Enterprise organizations only), omitting a setting leaves it unchanged. Sending it as `null` clears it, so the channel or workspace inherits it again. Blank text for `instructions` clears the instructions too.

```json
{"settings": {"model": null, "instructions": ""}}
```

Sent with Update Slack Channel, this clears the channel's model and its instructions, and leaves the four omitted settings alone. Two cases have their own rules for `null`: the reply mode (`reply_mode`) and a restricted pool in `environment_id`. Her reset code shouldn't assume that the general rule covers them.